The deploy script for a shipyard's apprentice tracker pastes its secret into a settings field that silently cuts long values short. Every attempt to fetch the apprentices' Claude courses is now rejected as unauthorized.

A 401 from `GET /v1/organizations/academy/enrollments`, the Admin API endpoint that lists Claude Academy enrollments, has three possible causes. The key may not be an Enterprise Admin API key, it may have been disabled or deleted, or the request may have carried only part of it. The shipyard hit the third case, so the developer has to store and send the complete key. If the full value still fails, the next checks are whether the key is active and what kind it is. Swapping in a Console Admin API key or a Developer API key won't help, since this endpoint accepts neither. Only an active Enterprise Admin API key, sent whole, gets past the 401.